**New to Claude Code here. Can I change a setting by typing one line, without clicking through a menu?**

Yes. Version 2.1.181 of Claude Code introduced the `/config key=value` syntax, which sets any setting straight from the prompt. For example:

```text
/config thinking=false
```

The syntax works in interactive sessions, in print mode (`-p`) and in Remote Control sessions. If you don't know which key to type, Claude Code 2.1.183 added a help option that lists all the available shorthand keys for `/config key=value`:

```text
/config --help
```